After a book fair, Ines comes back to her small press with hundreds of new sign-ups, one address scribbled on a napkin, and a set of outdated addresses to clear out. She also wants to label poetry readers separately.

The Migma plugin for Claude, used for email marketing, lists eight tools whose names concern the audience. Four deal with contacts: `migma_add_contact`, `migma_bulk_import_contacts`, `migma_create_contact_import` and `migma_batch_delete_contacts_by_email`. Two deal with segments, meaning portions of the audience: `migma_create_segment` and `migma_delete_segment`. Two deal with tags: `migma_create_tag` and `migma_delete_tag`. Going by the names, the napkin address fits `migma_add_contact`, the fair sign-ups fit the import tools, the outdated addresses fit the batch delete tool, and the poetry label fits `migma_create_tag`.